Halfway through a hackathon, a team building a workout-program generator notices that its twelve-week plans appear all at once after a delay. Claude passes each plan to a `save_program` tool. Teammates disagree about whether their Google Cloud setup is the Google managed or the Anthropic managed kind, and someone suggests settling that before attempting a fix.

For this fix the distinction does not matter. Claude Models on Google Cloud supports fine-grained tool streaming through the Messages API for all models, under both the Google managed and the Anthropic managed offering. The feature releases tool input as Claude produces it instead of buffering and validating each parameter first.

The team adds `eager_input_streaming: true` to the tool and enables streaming on the request. Because fragments are unvalidated, the code concatenates the `partial_json` strings and wraps the final parse in error handling.